The Claude API's delete call for user profiles, `DELETE /v1/user_profiles/{id}`, permanently removes the profile you created on Claude Platform for one end customer. Put that customer's `uprof_` ID in the path, and authenticate with the credentials you used to create the profile. The call is intended for two events: the end customer closing their account, and the end customer asking you to erase their data. Check the ID before you send the request, because a completed delete can't be undone.